Self-hosted Claude Managed Agents is the deployment form of Claude Managed Agents in which you operate three pieces yourself: the server, the database behind it, and the sandboxes. Tool execution is handled by workers, which are programs that take work from the server. A worker runs the agent's shell tools and file tools inside one of the sandboxes that you provide.